For federal grants, a Claude user can search opportunities, awards, sub-awards and programs, with one tool for each. The opportunity tool is Search_Federal_Grant_Opportunities, the award tool is Search_Federal_Grant_Awards, sub-awards are handled by Search_Federal_Grant_Sub_Awards, and programs by Search_Federal_Grant_Programs. All four come from GovTribe, the government procurement and spending data integration listed in the Claude marketplace.